A veterinary chain opened a new clinic with its own Slack workspace, and the staff want the assistant the head office already mentions in chat. Dario is an Owner in the chain's Claude organization and a Workspace Admin in the clinic's Slack, the two roles required.

He adds a Claude Tag workspace pairing, which links the workspace to his Claude organization:

1. Go to **Claude's access > Channels > Slack** (https://claude.ai/admin-settings/claude-tag/channels/slack).
2. On the **General** tab, under **Connected workspaces**, click **Connect new**.
3. In a channel belonging only to the clinic's workspace, send `@Claude connect` with no other text, and paste the pairing code that Claude sends into the dialog.
4. Once the code is accepted, click **Next** and work through the remaining steps.
5. Click **Launch Claude** on the last step.